**`StopHookInput` and `stop_hook_active` (Python Agent SDK)**

`StopHookInput` is the input that a hook callback receives for `Stop` events, which the Python Agent SDK (`claude-agent-sdk`) calls when stopping execution. Its `stop_hook_active` field is a required `bool`, so the key is always in the dictionary. The value is `True` when Claude is already continuing because of a stop hook.

```python
class StopHookInput(BaseHookInput):
    hook_event_name: Literal["Stop"]
    stop_hook_active: bool
    last_assistant_message: NotRequired[str]
    background_tasks: NotRequired[list[BackgroundTaskSummary]]
    session_crons: NotRequired[list[SessionCronSummary]]
```